**Once the test prompts have run, what exactly does skill-creator have Claude do to evaluate the results?**

The evaluation is done together with the user. In the core loop of the skill-creator skill, from Anthropic's claude-plugins-official GitHub repository, this step tells Claude to create benchmark.json, run `eval-viewer/generate_review.py` to help the user review the outputs, and run quantitative evals. The script produces the eval viewer, which shows the user the results.

Some environments change the mechanics. In Cowork, which has no browser or display, Claude is told to use `--static <output_path>` to write a standalone HTML file instead of starting a server. On Claude.ai, the skill says to skip quantitative benchmarking, because it relies on baseline comparisons that aren't meaningful without subagents.